**How to Set a Quality Bar with Outcomes in Claude Managed Agents**

Outcomes is a feature of Claude Managed Agents that lets an agent check its work against a stated standard and correct itself without a human reviewing each attempt.

1. **Check that the task fits.** Anthropic says outcomes is particularly useful for tasks that require attention to detail and exhaustive coverage. It also works for subjective quality, such as whether copy matches a brand voice or a design follows visual guidelines.
2. **Write the rubric.** Describe what success looks like. The bar could be a structural framework, a presentation standard, or a set of requirements that need to be met.
3. **Let the agent run.** The agent works toward the rubric and produces its output.
4. **Leave the evaluation to the grader.** A separate grader assesses the output against your criteria. It does so in its own context window, which keeps it from being influenced by the agent's reasoning.
5. **Allow for revision.** When something isn't right, the grader pinpoints what needs to change, and the agent takes another pass.
6. **Get notified.** A webhook can tell you when the agent is done.

**Reported results.** In testing that Anthropic reported on May 19, 2026, outcomes raised task success by up to 10 points over a standard prompting loop, and the largest gains came on the hardest problems. File generation improved as well: Anthropic's internal benchmarks showed +8.4% task success on docx and +10.1% on pptx.